All that a board-game rules explainer's developer needs is one file he can open to see which questions his Claude app handles worst. The Claude API skill always extracts `build-report-lite.mjs` into `shared/evals/report/`, and it produces exactly that: a single static `report.html`.

The page holds a summary for each variant (a version of the app, named `baseline` or `v<N>`), a sortable per-case table showing the primary metric per variant, split, tags and prompt, and a link to each trace file. Sorting by the metric surfaces the weak cases. The lite builder inlines no transcripts and draws no charts, so reading a conversation means following its trace link. It runs with `node` or `bun` and is the choice whenever the full viewer, `build-report.mjs`, is missing from the skill directory.